**I always thought five minutes was a hard cap for MCP tools over HTTP in Claude Code. A colleague says his runs for 12. How?**

Five minutes is the default idle timeout over HTTP, and it isn't a cap on total running time. Claude Code starts a timer when Claude calls the tool, and each progress update (formally, a progress notification) resets that timer to zero. The call ends early only if the timer reaches the idle timeout, so a tool that keeps sending updates has time to finish.

A tool that updates 12 tablets at about a minute each and reports after every one can run for 12 minutes this way. The Claude app differs: on the web and desktop it limits a remote MCP server's tool call to four minutes in total.